**Reserved MCP server names: "Claude Browser" and "Claude Preview"**

"Claude Browser" became a reserved MCP server name in Claude Code 2.1.205 (July 8, 2026), alongside "Claude Preview". The reservation came ahead of the Claude Desktop pane rename. As a result, MCP servers that a user configures could no longer register under either of the two names.